On the back of a receipt, Priya has drawn a holder for the brushes in her pottery studio. She also has a phone picture of a similar holder she saw at a craft fair, and she wonders whether either one is enough to begin a proper model.

Either can serve as the starting point in Claude 3D Builds, the beta feature that Anthropic introduced on Dec 21, 2026. Its first step, "Design it," accepts four kinds of input: a description, a photo, a sketch, or a CAD (computer-aided design) file. Priya could begin from her sketch, from her photo, or from a written description. Once a 3D model exists, she has two ways to revise it. She can ask Claude for changes, or she can adjust the model herself.